**Q: I've used hooks in Claude Code for a while. Why did Anthropic add mods as well?**

According to Anthropic, developers had been asking for more control over how Claude Code works without having to wait for the company to ship a feature. Hooks gave users some of that control, but they have three limits: hooks can't rewrite events, draw new UI, or replace features. Mods, the small TypeScript functions introduced on October 1, 2026, can do all three. Anthropic also said it wants Claude Code to feel like yours, shaped to the way you work. Before launch, it shared the design for mods on GitHub to collect feedback from developers.